**Can a colleague pick up my Claude message thread from her own account if I paste her the response `id`?**

The `id` alone isn't enough. A message thread (beta on the Claude Messages API) is tied to whoever created it. A continue request from a different organization, workspace, user or service account is one of the causes of a 404 with `error_code` `thread_not_found`. Stick to one API key and one workspace for the life of a thread; on Claude Platform on AWS, stick to the same IAM role or user.

For a handoff, give her the conversation itself. She can send it in full, with `system` and `tools`, in a create request of her own and continue from that response's `id`.